Amazon Selling Partner is a plugin listed on the Claude marketplace. It connects a seller's Amazon Seller Central account to Claude, so that the seller can ask Claude about that account's sales, inventory and listing performance. The plugin is currently in beta, and its marketplace page offers it through an "Add to Claude" link. It includes both skills and slash commands.